`modelPricing` is the managed setting through which a Claude apps gateway passes its `pricing` rates from `gateway.yaml` to signed-in clients. With Claude Code v2.1.268 or later on the server, the gateway puts the rates into the `managed` policies it serves. Developers matched by a policy then see those rates in `/usage`, the status line, and OpenTelemetry. Clients apply the setting in Claude Code v2.1.242 or later, and need v2.1.271 or later to see a markup. A developer who matches no policy receives no managed settings and stays at list price.